A contracts manager wants to glance at results right away, keep a plain data file, and hand her team a proper spreadsheet. Step 5 of the `/tabular-review` skill in the corporate-legal plugin (GitHub repository anthropics/claude-for-legal) writes the review table in three formats. Markdown is always written, for in-session review. CSV is always written too, as a pair: one `.csv` file holds the values, and a companion `_sources.csv` holds the quotes and their locations. The split keeps the main file clean and the evidence trail complete. The third format is either Excel (`.xlsx`) or Google Sheets, whichever the user works in, and the skill tells Claude to ask rather than guess. She can also state a format up front with `--output <xlsx|gsheets|csv>`.